**Adjusting how often tools fire without changing `tool_choice`**

An agent built on Claude Opus 5.6 with the Claude API may answer directly when you expected it to call a tool. Under `tool_choice` `auto`, start gently with "Use the tools to investigate before responding." If that doesn't move it far enough, the firmer "Always call a tool first before responding." goes further. For the opposite aim, conservative triggering, write "Use your judgment about whether to call a tool or respond directly." All three sentences belong in the request's system prompt.